Dependency, de-socialization and bias are three of the six ethical tensions that the Claude Academy course AI Fluency for K-12 Educators asks teachers to consider. Dependency asks when reliance on AI might replace thinking students need to do themselves. De-socialization asks when AI could displace human interaction, collaboration or relationship-building. Bias asks when AI might reinforce narrow perspectives, stereotypes or existing inequities. Each is posed as a question for the educator to weigh in their own context.